Picture a review pipeline whose prompt still says "only report high-severity issues" from the days of an older model. After the model is swapped, bugs that used to be flagged are missing from the output. The new model might have found them and then withheld them, because it judged them beneath the threshold the prompt set and honored that instruction more faithfully. Phrases like "don't nitpick" and "be conservative" can do the same. With Claude Opus 4.8, this drop in recall is likely a harness effect rather than weaker capability.